**Q: I noticed methods in the Anthropic SDK for Rust take a single params argument. I assume that's to leave room for future options?**

Correct. The repository's CLAUDE.md says a method takes one argument, its params, so that an optional parameter can be added later. The argument is normally `impl IntoParams<Params>`, and the method does not clone params that it only reads. A method whose body is not JSON, such as an upload, takes `Params` or `impl Into<Params>`.

Related rules govern the types. A public type is `Debug`, and `Clone`, `Send` and `Sync` where it can be. A future that a method returns is `Send`. Types from another crate enter the public API only on purpose, because they tie the SDK's major version to theirs.